`/one-pager [company]` is a command in the Investment Banking plugin, part of Anthropic's GitHub repository anthropics/financial-services. It creates a strip profile, meaning a professional one-page summary of a company, for use in pitch books and deal materials, and it works from a branded PowerPoint template. The argument is a company name or ticker. When the user supplies neither, the command asks, "What company would you like to profile?"

```
argument-hint: "[company name or ticker]"
```